So that a teacher can watch steps check off while a lesson is being tiered, Claude is told to list them in a task-list or to-do tool, and the only accepted reason to skip this is that the conversation has no such tool. Claude is also to give a one- or two-sentence preview of the coming work after the draft offer has been answered, which sets the teacher's path. Both instructions come from `k12-lesson-differentiation` in Anthropic's anthropics/k12-teacher-skills repository.